**`--client-label` for the Claude Code self-hosted runner**

`--client-label` was an option that Claude Code 2.1.248 (August 27, 2026) added to the `claude self-hosted-runner` command. It overrode the label that the runner registers with. Without an override, the label defaulted to the hostname. The environment variable `SELF_HOSTED_RUNNER_CLIENT_LABEL` offered an alternative way to supply the label.

```bash
claude self-hosted-runner --client-label <label>
```